**Q: I've done bookkeeping for years and always add up the columns myself. What is the Small Business plugin's report-builder skill supposed to do when a breakdown doesn't match the total?**

A: In Anthropic's Small Business plugin, the report-builder skill tells Claude to check before delivering that the grouped rows sum to the total. If they genuinely don't tie, the report should state the gap and its cause:

```
Sales by location sums to USD 41,900. Total sales is USD 43,200.
The USD 1,300 gap is unallocated invoices with no location set.
```

The skill reasons that an owner who adds the columns and gets a different number stops trusting every later report, and that naming the gap builds more trust than hiding it.